The agent toolset in Claude Managed Agents is requested by the type string `agent_toolset_20260401` inside an agent's `tools` array. Two fields configure it. `default_config` holds the toolset's default settings, such as the permission policy, and `configs` is an array of settings for individual tools, each identified by `name`. This Ruby fragment belongs in a `client.beta.agents.create` call, where it selects the `auto` policy (a call can pause for approval) and disables both web tools.

```ruby
tools: [
  {
    type: "agent_toolset_20260401",
    default_config: {permission_policy: {type: "auto"}},
    configs: [
      {name: "web_fetch", enabled: false},
      {name: "web_search", enabled: false}
    ]
  }
]
```